The fund-health rules in Anthropic's Claude for Financial Advisors plugin bar fund-health content from two kinds of place: anywhere a figure is measured against a reference, and any proposed change. Fund-health content means the health flags that a connected platform returns on a portfolio's funds, together with the fund ideas beside them. The rules name four outputs it stays out of, which are a drift table, a draft plan, a before-and-after comparison and a rationale memo.